**No idle event after stopping the agent**

A client that interrupts a Claude Managed Agents session (beta) and then waits for `session.status_idle` may not see that event. One cause is workflow runs. If the session has a run in progress, that run can hold the session's status at `running` even after the interrupt. Open workflow runs, however many there are, are not ended by a `user.interrupt` event, so code for such sessions can't count on the usual idle signal.